The deprecation of Claude Sonnet 3.5, announced on August 13, 2025, covered both of its model IDs on the Claude API: `claude-3-5-sonnet-20240620` and `claude-3-5-sonnet-20241022`. The announcement fixed their retirement for October 28, 2025. It also named a migration target. Anthropic recommended Claude Sonnet 4.5, whose model ID is `claude-sonnet-4-5-20250929`, for improved performance and capabilities.